**Design note: permission modes in cloud sessions and Remote Control sessions**

Two kinds of Claude Code session can be used from claude.ai/code and the Claude mobile app: cloud sessions, and Remote Control sessions, which run on your local machine. They handle permission modes, the setting for what Claude may do without a prompt, in different ways.

*Cloud sessions.* The list has three entries: Accept edits, Plan, and Auto. Bypass permissions is not among them. Auto is present unless your organization has turned it off, and claude.ai/code grays it out when the selected model lacks support. Accept edits deserves attention here, because in most cloud sessions it allows Claude to run most shell commands and make most file edits with no prompt. A `defaultMode: "acceptEdits"` value in settings is honored by cloud sessions.

*Remote Control sessions.* The app mirrors the mode of the local session. Its dropdown displays whichever mode that session is in, including a mode set from the terminal, and it refreshes when the mode changes in the app or in the terminal. Bypass permissions is the exception and isn't reflected. A session hosted by the desktop app or the VS Code extension reports each mode change to claude.ai as it happens, just as a terminal-hosted one does.

*Setup consequences.* Remote Control depends on the local machine being signed in with your claude.ai account, and API keys aren't supported. The starting mode can be fixed when the local session launches:

```bash
claude remote-control --permission-mode acceptEdits
```